**How do people get colored text in a Claude Code status line? Which codes, and does it differ between Bash and Node?**

The color comes from ANSI escape codes, which are terminal color sequences that the script prints around its text. Claude Code's multi-line status line example uses `\033[36m` for cyan, `\033[32m` for green, `\033[33m` for yellow, `\033[31m` for red, and `\033[0m` to reset to the default. Its Bash version outputs them with `echo -e`:

```bash
CYAN='\033[36m'; RESET='\033[0m'
echo -e "${CYAN}[$MODEL]${RESET}"
```

Here `MODEL` holds the `model.display_name` value. The Node.js version writes the same codes with a `\x1b` prefix instead:

```javascript
const CYAN = '\x1b[36m', GREEN = '\x1b[32m', YELLOW = '\x1b[33m', RED = '\x1b[31m', RESET = '\x1b[0m';
```